Hana is a product manager who needs a short demo for her team and has opened traditional editing software exactly once before closing it. She wonders whether any tool is meant for people like her. Cardboard, an AI video editor in the Claude marketplace, says it supports people and teams who need video without learning a timeline, the track-by-track layout that editing programs use. Its listing names creators, bloggers, youtubers, podcasters, marketers, engineers, founders, designers, product managers, builders, editors, educators, small business owners and teams. Product managers are on that list. In Cardboard, Hana describes the video she wants in the chat and can watch, change and export the edit there.